A developer for a property-management portal has set up an agent to draft rent statements on the first of each month. To see whether it works, he keeps editing the schedule to fire two minutes from now, waiting, and then changing it back.

A single call replaces that routine. His job is a scheduled deployment in Claude Managed Agents (beta), and its `run` endpoint runs the deployment outside its cron schedule. In the Python SDK:

```python
run = client.beta.deployments.run(deployment.id)
```

A session is created immediately, and a deployment run, the record of one attempt, is written with `trigger_context.type: "manual"`. Scheduled attempts carry `"schedule"` in that field, so his tests are easy to tell apart in the history. This lets him test the deployment before committing to the schedule, and manual runs are also allowed while a deployment is paused.